# Request audit: settings to remove, keep or add when leaving Claude Opus 5.5 for Claude Fable 5.2

Some settings that are valid on Claude Opus 5.5 depend, on Claude Fable 5.2, on where the request runs or how the organization is configured. Audit them one at a time.

**Remove conditionally: `speed: "fast"`.** This setting turns on fast mode. Delete it in Claude Managed Agents and on any platform or hosting option that doesn't list fast mode for the model you are adopting. Delete it in Claude in Microsoft Foundry too, where fast mode is reached by calling a `claude-fable-5-2-fast` deployment, available for deployments hosted on Anthropic. In Messages API requests on other platforms that list the model, it stays, and cost should be re-baselined against fast mode prices.

**Optional: the `fast-mode-2026-02-01` beta header.** Claude Fable 5.2 has no need for it. On the Claude API, leaving it in place does not break a request.

**Remove conditionally: `strict: true` and `output_config.format`.** These request structured outputs: strict tool use and JSON outputs. In an organization with customer-managed encryption keys, Claude Opus 5.5 supports structured outputs, while Claude Fable 5.2 and Claude Mythos 5.2 do not. Such an organization strips both settings, asks for tool calls through `tool_choice` `auto` plus an instruction naming the tool, and checks the results with its own validation code.

**Add: `effort`.** A missing value matters as much as a leftover one. This parameter sets thinking depth, and its default rises from `medium` on Claude Opus 5.5 to `high` on Claude Fable 5.2. The request still succeeds, so the difference surfaces only in cost, latency, and results.